The archived state of a Claude Managed Agents memory store (public beta) is permanent, with no unarchive available. It blocks attaching the store to new sessions, updating the store, and creating or updating its memories, which are the text files inside. Four API actions remain open: reading memories, deleting memories, redacting past versions (the immutable snapshots of each change) and deleting the whole store.